A capture-the-flag training site generates practice challenges with Claude Mythos 5.1. Its developer hears that a newer version is out and prepares a one-line pull request that swaps `claude-mythos-5-1` for `claude-mythos-5-2`, to merge that afternoon.

One check comes before the merge. Claude Mythos 5.2 is the counterpart to Claude Fable 5.2, with the same capabilities, but it is available only to organizations verified through Anthropic's verification programs. The Cyber Verification Program is one such program. An organization should confirm that it has access to Claude Mythos 5.2 specifically before it switches model IDs.

So the developer holds the pull request, confirms the organization's access to the new model, and changes the ID afterward. The rest of the migration still applies, including re-running the effort sweep and re-baselining cost and latency.